Re-running the Claude Cookbook's retrieval augmented generation (RAG) notebook from July 2, 2024 does not have to re-embed the documents. Two checks come first: whether embeddings and metadata are already in memory, and whether a pickle exists at `./data/{name}/vector_db.pkl`. That file stores the embeddings, the metadata and the cached query embeddings, which are held in the `query_cache` dictionary. Both checks open the Python method `VectorDB.load_data`, where `self.db_path` is the pickle path.

```python
if self.embeddings and self.metadata:
    print("Vector database is already loaded. Skipping data loading.")
    return
if os.path.exists(self.db_path):
    print("Loading vector database from disk.")
    self.load_db()
    return
```